**Q: We have one very noisy alerts channel where almost nothing needs action. I'm guessing that pointing the oncall-kit at it is the quickest way to run up the bill?**

Your guess matches the kit's own advice. Anthropic's oncall-kit says in `templates/routines.md` that the one thing you control that dominates cost is which channels the watch routine covers. That routine has Claude watch alert channels and run a triage when a new alert lands. It costs nothing when nothing fires, while a single triage runs to roughly 30–100k tokens by the kit's order-of-magnitude, model- and stack-dependent estimate.

The template's instruction is: "don't watch high-volume channels whose alerts are rarely actionable — fix those alerts first". Leave the noisy channel out of the watch list until its alerts have been cleaned up.